**Connecting Claude for Legal to a team's own systems**

When a connector has not been configured, the skills in Anthropic's Claude for Legal plugins fall back gracefully and there are no silent no-ops, according to the repository's README. Teams that do want their own systems connected, whether an e-discovery platform, a launch tracker, an HR information system (HRIS), a document management system (DMS) or a contract lifecycle management system (CLM), do so by pointing the plugin's `.mcp.json` file at them.